To pull every Zoom meeting between two dates before writing a CSV, a script can call the report endpoint `GET https://api.zoom.us/v2/report/users/me/meetings`. The dates go in `from` and `to`, a `page_size` of 300 sets the page length, and `next_page_token` selects the next page of results. The `Authorization` header holds a Bearer access token.

```javascript
params: { from: fromDate, to: toDate, page_size: 300, next_page_token: nextPageToken },
headers: { 'Authorization': `Bearer ${accessToken}` }
```

This request is the first step of `exportMeetingsToCSV(fromDate, toDate, outputPath)`, a sample function in the Usage Reporting & Analytics guide of the Zoom plugin for Claude.